**Raw media and events in the Zoom Video SDK for Windows**

Raw data, in the Zoom Video SDK for Windows, means audio and video frames that an application handles directly. The `video-sdk/windows` skill of the partner-built Zoom plugin, found in Anthropic's knowledge-work-plugins repository, says that this C++ library lets an application capture such frames, as YUV420 for video and PCM for audio, and send its own audio or video into a session. The library also handles joining and leaving sessions, screen sharing or custom share sources, and recording to the Zoom cloud.

Memory modes for raw data are set at initialization. The skill's quick start fills a `ZoomVideoSDKInitParams` structure and assigns the same heap mode to video, share and audio:

```cpp
ZoomVideoSDKInitParams init_params;
init_params.domain = L"https://zoom.us";
init_params.enableLog = true;
init_params.logFilePrefix = L"zoom_win_video";
init_params.videoRawDataMemoryMode = ZoomVideoSDKRawDataMemoryModeHeap;
init_params.shareRawDataMemoryMode = ZoomVideoSDKRawDataMemoryModeHeap;
init_params.audioRawDataMemoryMode = ZoomVideoSDKRawDataMemoryModeHeap;

ZoomVideoSDKErrors err = video_sdk_obj->initialize(init_params);
```

The result of `initialize` has the type `ZoomVideoSDKErrors`. This call is the second of five steps. Before it, `CreateZoomVideoSDKObj()` supplies the `IZoomVideoSDK*` held in `video_sdk_obj`. After it, `addListener(myDelegate)` registers a delegate, the object that acts as event listener, and `joinSession(session_context)` hands back an `IZoomVideoSDKSession*`. The last step runs a Windows message pump, a loop that processes Windows messages so that SDK callbacks work.

One callback matters in particular for displaying video. When subscribing to video fails, the skill directs the developer to make the subscription in `onUserVideoStatusChanged`. For custom interfaces, it also links a Canvas vs Raw Data guide on choosing a rendering approach and a Raw Video Capture guide on YUV420 frame processing.